The founder of a small marketing agency blocks out an afternoon to move his Claude Team plan onto the company login. He is the Primary Owner, but an outside IT administrator holds the passwords for nearly everything else.

His role lets him set up single sign-on (SSO), which Claude offers for Team plans, Enterprise plans and Console organizations. He also needs access to two systems outside Claude. One is the DNS settings for the company's email address domain, where the record proving domain ownership gets published. The other is the company's SSO Identity Provider (IdP), the service employees use to log in to third-party applications, for example Okta or Google Workspace.

Anyone who lacks permission to manage Claude or the company's DNS settings should contact the organization's IT Administrator, so he emails his before starting.